Replacing the token in an `Authorization` header while keeping the credential's ID takes one Python call. Write the header's whole value, with the `Bearer` scheme, and include any other headers that the credential needs:

```python
import os
import anthropic

client = anthropic.Anthropic()

credential_id = "apc_01SvpyRQK3nN6eH9uhRA7n1q"
bundle_id = "capp_011CZkZjLP1cWxj5EtMmdgbq"
secret = os.environ["NEW_BILLING_API_KEY"]

credential = client.beta.organization.claude_tag.bundles.credentials.update(
    credential_id,
    bundle_id=bundle_id,
    auth={
        "type": "bearer",
        "headers": [{"name": "Authorization", "value": f"Bearer {secret}"}],
    },
)
```

Afterward, `credential.id` matches `credential_id`. Read the credential beforehand to verify its hosts and settings. The call is the `update` method for `bearer` Claude Tag Bundle credentials in the Claude Tag API (beta, Claude Enterprise organizations only).